ToolUniverse, the ecosystem of scientific tools that Claude can reach through a desktop extension in the Claude Desktop App, is open source software. It is released under the Apache License 2.0, which allows free access to all of its features. The source code is available on GitHub, in a repository that also holds documentation and a community. ToolUniverse's MCP Server Documentation gives more details on accessing the integration.